Questions about handling a click, using icons or configuring the DevExtreme Button component (dxButton) have a dedicated skill in the Claude marketplace. Developers can ask them for Angular, React, Vue, jQuery or ASP.NET Core Controls. DevExpress includes this help in its Dx Devextreme plugin under the skill name devextreme-button.